The Open Targets integration for Claude depends on Claude's ability to use remote connectors. What the connector supplies is a purpose-built interface, together with instruction, for accessing the data and analyses held in the Open Targets Platform and for interpreting them. The Platform is a tool for systematically identifying and prioritizing potential therapeutic drug targets.